**Q: We haven't connected any HR systems. Doesn't that mean Anthropic's HR Plugin is useless to us until we do?**

No. Every command and skill in Anthropic's HR Plugin works standalone, using details you provide, pasted handbook content or uploaded CSV data. MCP connectors, which link the plugin to your tools, add to that baseline:

- Offer drafts: HRIS and ATS for auto-fill
- Onboarding checklists: HRIS and a knowledge base for templates
- Performance reviews: HRIS for review history
- People reports: HRIS for live data
- Policy lookup: a knowledge base
- Comp analysis: a compensation data MCP

The README calls the connected mode "supercharged," but no connector is required to start.